SEP-1686, the Model Context Protocol (MCP) tasks proposal created on 2025-10-20, identified a missing capability in the protocol of that time: a client could not explicitly retrieve the result of a tool call after the call had completed. If the result was dropped, the client had to call the tool again. The proposal called this undesirable for tools expected to take minutes or more.